**Staying in the loop while an agent prepares a pull request**

Two pieces work together when an agent in Claude Managed Agents (beta) takes a change to a pull request. Watching progress and steering the agent happen through the session event stream. Creating the branch, committing and pushing are done with the GitHub MCP server, whose tools a Python agent definition adds with this `tools` entry:

```python
{"type": "mcp_toolset", "mcp_server_name": "github"}
```